**Q: I'm an illustrator selling prints and shirts on Big Cartel. Am I right that the BigCartel Sales & CRO Skills - Automations.app plugin has a product-page skill meant for sellers like me?**

You are. The skill is `improve-big-cartel-product-pages`, and the plugin's listing in the Claude marketplace names artists, makers and independent shops as its audience. Its goal is better conversion on Big Cartel product pages, meaning more visitors to a page going on to buy. The listing says it covers photos, variants, sizing, price, stock and accurate product copy. For an illustrator, that could mean working on the photos of a print or the size options and description of a shirt.